**Q: Click analytics in the Bitly plugin for Claude: which tools?**

Seven tools in the Bitly plugin for Claude deal with link analytics, and each name begins with `link_`:

- `link_metrics`
- `link_clicks_summary`
- `link_countries`
- `link_cities`
- `link_devices`
- `link_referrers`
- `link_referring_domains`

Going by their names, `link_metrics` and `link_clicks_summary` are the general ones, `link_countries` and `link_cities` concern location, and `link_devices` concerns devices. Referral sources have two separate tools, `link_referrers` and `link_referring_domains`. All seven appear in the tool list on the plugin's Claude marketplace page.